**Q: Claude Tag told me `Fast mode is on for this thread.` but it feels no quicker. The thread was on Sonnet. What gives?**

That short reply is the clue. Fast mode runs on Opus models, so for a session on another model, such as Sonnet, `@Claude !fast` normally switches to Opus and names the new model in the confirmation. When the session was on a non-Opus model and the reply says only `Fast mode is on for this thread.`, Claude couldn't make the switch. The session keeps its model, and replies on that model stay at standard speed.

One cause is that no Opus model is among the models you can use. The footer of each Claude reply in Slack names the session's current model.